The async tools feature of the Claude API is optional and meant for custom tools that are slow. It changes what the `tool_result` block, the application's reply to a tool call, can contain. In the user message that follows Claude's call, the block can have `status: "running"`. The application then delivers the tool's actual output in later messages.